Partway through preparing an estate review, an advisor remembers a letter from the client's attorney and mentions it. He had already said which system to rely on at the start, so he expects the letter to be folded straight in.

The estate-and-tax-brief skill of Anthropic's Claude for Financial Advisors plugin handles it differently. Under its Ask-Once, Then Route Convention, Claude asks the advisor which system is the household's book of record, meaning the one to trust for a given kind of data. That question is not a one-time check at the start. Anything the advisor brings up mid-gathering, such as a CRM note or an outside document, counts too, and gets the same question before it is merged into the brief. So before the attorney's letter joins the data, the skill has Claude put the book-of-record question to him about it.